**I'd rather not type the SMTP password on a `kubectl` command line where bash history records it. What's the safe approach for self-hosted Claude Managed Agents on Kubernetes?**

Read it into a variable first. Run this on its own, type the password, and press Enter:

```bash
IFS= read -rs SMTP_PASSWORD
```

Next, patch it into the `cma-server-keys` Secret and clear the variable:

```bash
[ -n "$SMTP_PASSWORD" ] && printf '{"data":{"CMA_MAIL__PASSWORD":"%s"}}' "$(printf %s "$SMTP_PASSWORD" | base64 | tr -d '\n')" \
 | kubectl -n cma-server patch secret cma-server-keys --type merge --patch-file /dev/stdin
unset SMTP_PASSWORD
```

The merge patch keeps the Secret's other keys and prints `patched` when it works. If `server.secretName` is set, use that name in place of `cma-server-keys`. With `earlierNames: true` in your values file, use the earlier names. Restart the server afterward.